A URL such as `http://localhost:8000/mcp` works for testing an MCP server with Claude Code on the same computer, but it fails in the Claude app. For a server hosted at `rooms.example.com` with an unchanged path, the right URL is `https://rooms.example.com/mcp`: public, HTTPS, with the path and no port number. The reason is how the Claude app makes its connection, which comes from Anthropic's cloud and, unlike Claude Code's, uses only the standard HTTPS port.